An uploaded skill that has its `SKILL.md` instructions but lacks every other file may have been uploaded before Claude Desktop 2.19675.1, when uploads retained only the instructions. A Claude for Government user gets the files back by first updating the app and then uploading the original skill file a second time. Any edits made to the skill are overwritten in the process. The option to select during that second upload is **Upload and replace**.